**The roadmap-update workflow**

The roadmap-update skill in Anthropic's Product Management plugin lays out a workflow of four numbered steps:

1. Understand Current State
2. Determine the Operation
3. Generate Roadmap Summary
4. Follow Up

Claude is told first to learn what the roadmap holds today, then to ask what the user wants done to it, then to produce a roadmap view, and finally to offer further help such as audience-specific formatting or drafted communication about the changes.